**I spotted `"database.*query|query.*database"` in a Claude API trace and thought something had garbled a sentence. Is that normal output?**

That is a deliberate search pattern. With the regex variant of tool search (`tool_search_tool_regex_20251119`, on Claude 4.5 and later models), Claude looks for tools by writing Python `re.search()` patterns instead of natural language. The one you saw matches "database" and "query" in either order.

Two other common shapes:

- `"weather"` matches tool names and descriptions that contain that word.
- `"get_.*_data"` matches tools such as `get_user_data` and `get_weather_data`.

Matching is case-insensitive, so `"weather"` also hits "Weather" in a description. A pattern can be at most 200 characters long. For searches written as ordinary phrases, use the BM25 variant, `tool_search_tool_bm25_20251119`.